`pause_turn` is the `stop_reason` on a Claude API batch result whose agentic loop, the server-side cycle that runs server tools such as web search, reached its per-turn iteration limit. To continue the turn, submit a follow-up request that contains the returned content. Requests that enable Resumable Messages, a beta feature, are handled differently: the paused result is continued in a later batch, and its resumption token is sent along with the paused content.